A release engineer named Hana wants her Claude Code mod to leave two separate lines in the terminal transcript, one for lint results and one for the deploy. She first thought of calling them `lint results` and `deploy/prod`, and wondered whether both could simply share one label.

Each line is a row, added with `$.ui.place` (Claude Code v2.1.314 or later), and the call takes an `id`. The author invents that name, much like `build-status`. It may contain only letters, digits, `_`, or `-`, from 1 to 64 of them, so the space and the slash in her names don't qualify. Every row the mod has in the transcript also needs an `id` of its own.

```javascript
await $.ui.place({ id: 'lint-results' })
await $.ui.place({ id: 'deploy_prod' })
```

Her `ui.render` hook at the `Placed` render site then draws each row by its `id`.